An oncologist launches a forecast using only the documents she attached. Reading a step's instructions later, she sees a line about searching the web and asks what happens to it when no searching is available.

Anthropic's Clinical Trial Forecast skill, which estimates the probability that a registered trial meets its goal, handles this with notes at the top of each step's prompt. The prompt starts with a note on the local source library. When the run has no outside source, it also carries a note saying that only the project files are available.

The skill tells the sub-agent, the separate agent doing that step, what to do in that case. Wherever the prompt says to search the web or query a connector, it uses the files instead. Whatever the files lack is written down as a gap.